**`/plugin help` and plugin arguments in Claude Code sessions**

`/plugin help` prints the list of `/plugin` subcommands inline in an interactive Claude Code terminal session. It requires Claude Code v2.1.337 or later.

```text
/plugin help
```

Where a subcommand takes `<plugin>`, write either the plugin's `name` or the qualified `name@marketplace`. Some subcommands, such as `update`, aren't offered by `/plugin`; for those, run `claude plugin` in your shell.